`POST /v1/organizations/spend_limits` and `DELETE /v1/organizations/spend_limits/{spend_limit_id}` form the set-and-clear pair for per-user overrides in Claude Enterprise's Spend Limits API. The `POST` pins one member to a specific limit regardless of what they would inherit from a group, seat tier or organization default. The `DELETE` removes that pin and returns the member to the inherited limit. If nothing exists to inherit, the member ends up unlimited. Both calls need an Enterprise Admin API key with the `write:spend_limits` scope.